Cache-hit multipliers in Claude API prompt caching come in three tiers, each a fraction of a model's base input price. The lowest, 0.025x, covers Claude Fable 5.2, Mythos 5.2, Fable 5.1 and Mythos 5.1. The middle tier, 0.05x, covers Claude Opus 5.6, Opus 5.5, Sonnet 5.6 and Sonnet 5.5. All other models use the standard 0.1x, including Claude Fable 5, Mythos 5, Opus 5, Sonnet 5 and the Haiku models. Mythos 5.2, 5.1 and 5 have limited availability.